A finance manager asked Claude Code to suggest ways of consolidating her company's blockchain ledger entries in TRES Finance, and she wants to know how each candidate rule is judged before it is proposed.

The judging is done by the tres-rollup-review skill in Mode A, its pre-create gate for candidates from tres-rollup-rules. Each candidate receives exactly one verdict:

- **PASS**: clean and ready to propose, with the exact sub-transaction and parent-transaction count included.
- **DROP**: the rule matches 0 sub-transactions and must not be created.
- **FIX**: a config problem, stated with the exact change. Examples are "minAmount > maxAmount" and a recipientIdentifier on an INFLOW rule that should be senderIdentifier.

Overlap has no verdict of its own. When a candidate overlaps, the skill in this TRES Finance plugin reports that as a note, and not as DROP or FIX.